**Getting Claude Tag working in guest and Slack Connect channels**

A chosen channel can have its Claude Tag switch on and still get no replies if a Slack guest is a member, because Claude's default in guest channels is off. Channels shared with another company through Slack Connect need the same extra step. Open the channel's page, go to the **Advanced** tab, and pick either **Channel only** or **Full access** under **How should Claude work in channels with guests**.